A continuous-improvement lead reads the brief chat version of the morning report, sees a scrap figure flagged, and wonders why no breakdown table or calculation comes with it. He also wants to be sure the figure will match the full version.

Both follow from Claude for Manufacturing's shared reply rules for the short report summary, which is sent when a whole report's full page was written somewhere the person can open. The summary carries no tables, logs or methods, because those are on the page. An exception or a decision is given as the thing and its number, with the explanation left on the page. Every number in the summary must be one that the page prints. To see how the figure arose, he opens the URL or file path given as the summary's last item.